`$client->beta->sessions->create` in the Anthropic PHP SDK depends on an earlier step: the agent that it references must already exist. Claude Managed Agents therefore has a fixed order, with agent creation first and session creation second. In PHP code the first step is `$client->beta->agents->create()`, which in production belongs in setup and not in the request path.

```php
// Step 1: the agent
$agent = $client->beta->agents->create(
    name: 'Coding Assistant',
    model: 'claude-opus-5-6',
    system: 'You are a helpful coding assistant.',
);

// Step 2: a session that references it
$session = $client->beta->sessions->create(
    agent: $agent->id,
    environmentID: $environment->id,
);
```